A deployment run marked `session_rate_limited_error` means that a Claude Managed Agents (beta) scheduled deployment was rate-limited at the moment its cron trigger tried to create a session. The record is written right away, and that trigger is not retried. The following occurrence on the schedule is the next attempt. This error type concerns the trigger only. Rate limits on API calls made inside a session are a separate matter, which the session handles by itself.